**Q: I've run velocyto and scVelo for years. What's the argument for switching to veloVI?**

The case made by `rna_velocity_velovi.md`, the veloVI reference in the scvi-tools skill of Anthropic's bio-research plugin (knowledge-work-plugins repository), rests on three limitations that it attributes to the traditional RNA velocity methods velocyto and scVelo. According to that file, they assume a steady-state or dynamical model, they are sensitive to noise, and they don't handle batch effects.

The same file says that veloVI, a deep learning approach, addresses these limitations in three ways: probabilistic modeling, better uncertainty quantification, and integration with the scVI framework. The older tools still appear in its workflow, where velocyto can generate the spliced and unspliced counts and scVelo handles preprocessing, plotting and a side-by-side comparison.